**Q: I've just edited a database migration and some login code. I've been doing this for years and those edits still make me nervous. Can PagerDuty's pre-commit plugin tell me if changes like these have led up to trouble before?**

It is built for that case. After you modify database migration files or authentication code, run `/risk-score` from the PagerDuty Pre-Commit Risk Score plugin. It identifies structural risk signals in your diff and cross-references them with past incident patterns from PagerDuty. The result shows whether similar changes have preceded incidents in the last 90 days. Keep that window in mind: the incident history it analyzes covers 90 days.